**I'm new to this and curious about the people side. Did anyone at YMCA South Australia say that using Claude changed how they think about AI?**

Regan Marshall, IT Manager at YMCA South Australia, did. The organization built a Claude skill that gives site directors coaching questions on their draft Children's Services risk assessments. Marshall described the effect this way: "The reframing of the task from writing a risk assessment with AI to writing feedback on a risk assessment was a significant moment for me." Marshall added, "It shifted my perspective on making AI work more human-focused rather than result-focused." In practice, the site director still does the work on the assessment, and Claude's contribution is direction on where the draft has gaps.